Token usage shows that the lights are on, and that is worth knowing, but it is not enough to measure the value of AI. Anthropic's article on Slack's human-agent teams therefore calls for measuring outcomes rather than activity. It compares the problem to message counts in Slack, where a rise can signal that people can't find what they need or fail to say what they mean the first time, a point made by Slack Chief Product Officer Jaime DeLanghe.